Before traffic begins, a Python service can place its common system prompt in the Claude prompt cache so that the first user may see a faster start. The system prompt is passed as a list of blocks, which lets the cache breakpoint sit on the text block and not on the placeholder message. No output is wanted, so the token budget is zero. The result is a pre-warm call through the Anthropic Python SDK's `client.messages.create`, whose `stop_reason`, `content` and `usage` can then be inspected:

```python
client = anthropic.Anthropic()

system_blocks = [{
    "type": "text",
    "text": "You are an expert software engineer...",
    "cache_control": {"type": "ephemeral"},
}]

prewarm = client.messages.create(
    model="claude-opus-5-6",
    max_tokens=0,
    system=system_blocks,
    messages=[{"role": "user", "content": "warmup"}],
)
print(prewarm.stop_reason, prewarm.content, prewarm.usage)
```